Writing a typed wrapper for his team's requests, Declan needs to know which extra settings he may attach to the entry Claude uses for remembering things, so his validator can reject typos before anything is sent.

In the Claude Messages API, the memory tool entry has `type: "memory_20250818"` and `name: "memory"`, plus five optional fields: `allowed_callers`, `cache_control`, `defer_loading`, `input_examples` and `strict`. Both `defer_loading` and `strict` are booleans, and `input_examples` is an array of maps. The `allowed_callers` field is an array whose values come from a fixed list: `"direct"`, `"code_execution_20250825"`, `"code_execution_20260120"` and `"code_execution_20260521"`. A valid entry using two of the optional fields:

```json
{
  "type": "memory_20250818",
  "name": "memory",
  "allowed_callers": ["direct", "code_execution_20260521"],
  "strict": true
}
```

His validator can treat any caller string outside those four as a mistake.